# Headers first, then the body: how the Anthropic TypeScript SDK divides a response in time

An HTTP response reaches a client in two parts, the headers and then the body. The time limits in `@anthropic-ai/sdk` are easiest to understand by asking which part each one watches.

For a non-streaming Claude API request, the API holds the headers back until the response is complete. Waiting for headers therefore means waiting for Claude to finish. The `timeout` option, 10 minutes by default and expressed in milliseconds, spans that entire wait and also the reading of the body.

For a streaming request or a file download, `timeout` stops mattering once the headers have arrived. It never cuts off a stream in progress. A started stream answers to a second setting, `streamIdleTimeout`, which fails the stream when no data shows up for 5 minutes. That setting also takes milliseconds, and `null` removes the limit. Both options can be placed on the client or on an individual request.

The `timeout` clock restarts with every attempt. When an attempt overruns, the SDK retries, twice under default settings. Only a timeout on the final attempt produces `APIConnectionTimeoutError`, which inherits from `APIConnectionError`.

Node.js adds a limit of its own beneath these: its `fetch` has a 5-minute limit that a larger `streamIdleTimeout` does not change. Allowing fifteen minutes of silence on Node.js takes two settings, the second supplied through `fetchOptions` with an `Agent` from `undici` version 7:

```typescript
import Anthropic from "@anthropic-ai/sdk";
import { Agent } from "undici"; // version 7

const fifteenMinutes = 15 * 60 * 1000;

const client = new Anthropic({
  streamIdleTimeout: fifteenMinutes,
  fetchOptions: { dispatcher: new Agent({ bodyTimeout: fifteenMinutes }) }
});
```